The earnings press release is the first required document in the workflow of the earnings-analysis skill, from the earnings-reviewer plugin in Anthropic's financial-services repository. According to the workflow, it is usually on the company's investor relations (IR) site under "Press Releases" or "News", in a PDF or HTML version. Claude is told to read the actual document to confirm the quarter and take the reported numbers from it. Its date must also match the release date found in Step 1, where the latest earnings period is identified, and that date should fall within the last 1-3 months.